**Q: To pull images out of a PDF, I assumed rendering each page was the quickest route. True?**

Not according to the pdf skill reference in the research agent of Anthropic's claude-agent-sdk-demos repository. Its performance tips for image extraction say that `pdfimages` is much faster than rendering pages, so that tool is the quicker route when the images are what you are after. The same tips add advice on resolution: use low resolution for previews and high resolution for final output. Both points appear in `research-agent/.claude/skills/pdf/REFERENCE.md`, under the heading on performance optimization.